**Q: I already write Playwright scripts. Can TinyFish give me a remote browser to drive from code?**

Use `tinyfish-browser`, a component of the TinyFish plugin for Claude. It creates a remote stealth Chrome session with TinyFish and controls it over CDP, the Chrome DevTools Protocol. The TinyFish listing in the Claude marketplace says to use it when a task needs programmatic browser control from code, such as writing or running Playwright, Puppeteer or Selenium scripts, so your Playwright work fits. It differs from `tinyfish-automation`, which is a goal-driven agent acting on websites in a live cloud browser; `tinyfish-browser` is the one meant for control from code.